`max_tokens=2048` and `model="claude-haiku-4-5-20251001"` are the settings in Anthropic's Python example of batch content moderation on the Claude API:

```python
response = client.messages.create(
    model="claude-haiku-4-5-20251001",  # Using the Haiku model for lower costs
    max_tokens=2048,  # Increased token limit to handle batches
    messages=[{"role": "user", "content": assessment_prompt}],
)
```

The Haiku model is picked to keep costs lower. The token limit is raised for batches: by comparison, the example function `moderate_message_with_definitions`, which handles a single message, sets `max_tokens=200`.